# Code review: reading structured output in the TypeScript Claude Agent SDK

A pull request uses structured outputs, which make an agent return JSON matching a JSON Schema.

```typescript
import { query } from "@anthropic-ai/claude-agent-sdk";

const schema = {
  type: "object",
  properties: { company_name: { type: "string" } },
  required: ["company_name"]
};
const prompt = "Research Anthropic and provide key company information";

for await (const message of query({
  prompt,
  options: { outputFormat: { type: "json_schema", schema: schema } }
})) {
  if (message.type === "result") {
    console.log(message.structured_output);
  }
}
```

**Approved: the request.** The import, the `outputFormat` value with `type: "json_schema"`, and the `for await` loop are all correct.

**Change 1: the condition is too loose.** This code treats every result message as a success. The SDK checks the agent's output against the schema and prompts again after a mismatch, but the number of retries is limited. When validation has not passed by that limit, the result is an error and contains no structured data. Please test all four conditions: the type is `"result"`, the subtype is `"success"`, `is_error` is false, and `structured_output` is present.

**Change 2: nothing catches the exception.** A single-shot `query()` throws after it yields an error result such as `error_max_structured_output_retries`. A stricter `if` skips the bad message, but the throw still follows, so the loop belongs inside `try`/`catch`.

Suggested replacement for the loop:

```typescript
try {
  for await (const message of query({
    prompt,
    options: { outputFormat: { type: "json_schema", schema: schema } }
  })) {
    if (message.type === "result" && message.subtype === "success" && !message.is_error && message.structured_output) {
      console.log(message.structured_output);
    }
  }
} catch (error) {
  console.error(`Session ended with an error: ${error}`);
}
```